Thinking blocks produced by Claude Haiku 5.5 have six readers among other models: Claude Opus 5.5, Claude Sonnet 5.5, Claude Fable 5.2, Claude Mythos 5.2, Claude Opus 5.6 and Claude Sonnet 5.6. No further model can use them. A conversation handed from Claude Haiku 5.5 to any of the six retains its earlier reasoning, on every platform that offers both models. The step from Claude Haiku 4.5 to Claude Haiku 5.5 preserves the reasoning as well.